**Review checklist: small diff details in the anthropic-sdk-python repository**

A reviewer applying the CLAUDE.md guide of the Anthropic SDK for Python can put these questions to a pull request.

- **How many callers does each helper have?** With only one, the helper is inlined. If the same logic shows up twice, one helper holds it.

- **Does any attribute in a class body have a docstring?** If so, every attribute is separated from the next by a blank line, whether documented or not. If none has a docstring, the attributes are packed together with no blank lines.

- **Are a function's steps visible?** Guard clauses, setup, the call and the handling of its result are separate steps with a single blank line between them, while the statements of one step stay together. A `return` sits with the lines that compute its value.

- **Is there spacing or commentary that adds nothing?** A short body doing one thing stays packed. A comment used as a divider is replaced by a blank line wherever a blank line will do.

- **Has reStructuredText (reST) been written?** The guide rules out the roles `:class:`, `:func:` and `:meth:`, double-backtick literals, `:param x:` fields, and directives like `.. warning::`.

- **Were docstrings rewritten just to remove reST?** Conversion happens only in a docstring the author was already editing, and the others are not churned.

- **Did a new test file appear for support added to several methods?** The expected form is one existing test extended per method, not a new file that re-tests everything.